**I raised the proxy's body limit for uploads. Is that all?**

*For Files API uploads to self-hosted Claude Managed Agents, my proxy now allows 500 MB bodies and 50-minute requests. Buffering is still on, and I set the idle timeout to exactly 10 minutes. Am I done?*

Not yet, since both remaining settings need to change for `POST /v1/files`. Switch buffering off for that endpoint. Then raise the idle timeout: it has to be longer than 10 minutes, so a value of exactly 10 minutes falls short. Your other two values are correct, and with all four in place the proxy is set up for the large, slow uploads that the Files API, in preview on self-hosted servers, has to handle.